A platform team lead keeps a spreadsheet of which workspaces each retired automation used to reach. He intends to disable the old rules first and copy the workspace lists from the responses afterward, and that order would lose the information.

In the Claude API, a federation rule binds an external OIDC identity to Anthropic and mints OAuth access tokens scoped to a workspace where the rule is enabled. Its workspace targeting includes the `workspace_ids` field and the legacy `workspace_id` field. Archiving the rule through `POST /v1/organizations/federation_rules/{federation_rule_id}/archive` clears this targeting: both `workspace_id` and `workspace_ids` are emptied. The lead should note each rule's workspaces before archiving it. The call itself requires an OAuth access token with the `org:admin` scope; an Admin API key won't work.